**Prompt cache hits dropped after we began assembling the Agent Skills list dynamically per request. Related?**

Likely, if the list now varies. On the Claude API, Skills render into the system prompt in a fixed order, which makes them part of the prefix that prompt caching reuses. An identical list yields the same prefix and a cache hit. A changed list, such as `[xlsx]` on one request and `[xlsx, pptx]` on the next, changes the prefix and misses. Keep the list consistent across requests, including its order. Pin your custom Skill versions as well: with `"latest"`, publishing a new version can invalidate the cached prefix if it changes the Skill's description.